An algebra teacher decides the final check question is too easy and asks for a harder one. It appears in both the plan and the student sheet, and he worries that the two will end up with different versions.

Step 5d of Anthropic's `k12-lesson-plan-creation` skill guards against this by having Claude make targeted edits to `lesson.json` first. That file is the lesson's common baseline, from which every document is made. Content registered in its `shared` part is edited there, once, and every document that pulls it follows identically. The skill lists what such content can be: a problem, a source, the exit ticket, vocabulary, look-fors and the context's numbers. The teacher's check question is the exit ticket, so when it is registered in `shared`, one edit there gives each document that pulls it the same new wording.